Skills in Claude are packages that hold a proven way of doing a task: the standards, the structure and the examples that made an earlier result work. After a skill has been created, Claude recognizes a matching situation, loads the approach and applies it automatically in any chat. The user doesn't restate guidelines or correct generic output each time a new conversation starts. Skills are available on Free, Pro, Max, Ultra, Team and Enterprise plans, and they need the Code execution and file creation setting turned on.